The expiry date is fine, the signing authority is listed as active, and the tool's name uses hyphens. Still, Claude can't reach a surveying firm's site records tool, which runs with a certificate that the firm made itself.

One cause remains on the list. The tool is a Model Context Protocol (MCP) server behind an MCP tunnel in Claude Enterprise, and the tunnel's proxy logs `tls handshake failed` for each request. That repetition means Anthropic rejects the proxy's certificate, which can happen when your own server certificate misses one of the tunnel's certificate requirements.

The developer checks the server certificate against those requirements, then renews it with a certificate that passes. A lone `tls handshake failed` line during a reconnect wouldn't justify this work, since that one is expected. On research preview tunnels, the procedure applies from release 3.0.0.